A port's berth-scheduling agent has a simple rule: when Claude asks to pause, sleep until the slow tide simulation returns. Then one response asks for a pause and also looks up a vessel, and the lookup's answer sits undelivered.

With async tools on the Claude API (supported models only), leaving a `wait` call unanswered for a while is called holding it. Hold only when an async call is running and the response calls no other tool. One message answers every call of a response, so holding would delay the lookup's first result. A server tool call or an MCP connector call with no result counts as another tool too. With no call running, there is nothing to hold for.

A valid hold ends at the earliest of three events: a running call has a result to send, the user sends a message, or the time limit passes.